Teaching Claude to get better at using a specific piece of software is, in Anthropic's view, something skills do well. Skills are folders of instructions, scripts and resources that Claude loads dynamically. As a partner example of this use, Anthropic highlights Notion's "Notion Skills for Claude," which appears under Partner Skills in the README of the anthropics/skills repository on GitHub.